**How much of the memory tree a provisioning script should build**

Only the top level belongs in a provisioning script for a Claude Managed Agents self-hosted worker that will serve sessions with memory stores. The script runs `sudo mkdir -p /mnt/memory && sudo chown "$USER" /mnt/memory` as the worker's user, ahead of worker startup, and stops there. A subdirectory made in advance for a particular store backfires, since the SDK worker rejects the work item if that path is already taken. That worker is `EnvironmentWorker`, from the Python, TypeScript or Go SDK. Its memory support runs only on POSIX hosts, meaning Linux or macOS, and case-sensitive filesystems are the recommended choice.